**Q: What does the report look like after Claude runs an enrollment or export through the Common Room plugin?**

The contact-actions skill supplies a results template. It shows the runId that identifies the run, the destination and the number of contacts, followed by counts of Succeeded, Failed and Pending contacts and a table of failure reason, contacts and fix:

```
## [Action] — Results
**Run:** [runId] · [destination] · [N] contacts
- Succeeded: [N]
- Failed: [N]
- Pending: [N]

| Failure reason | Contacts | Fix |
|---|---|---|
```

When filling in the table, Claude is told to report only the failure reasons that the action log, read with `commonroom_list_action_logs`, actually shows.